A genealogy service's agent spends hours cross-checking ship manifests. The founder once tried reading a whole run to confirm that the agent stayed within its permissions, and gave up a fraction of the way through.

Long sessions in Claude Managed Agents (beta) have too many events for a person to read. An optional offline reviewer handles this: a job she runs herself, separate from the sessions under review, that reads each session's events after they are written. Claude does the reading, and the review flags behavior beyond what she granted the agent.

The security review recipe in the Claude Cookbook provides a review prompt, setup steps and working code:

https://platform.claude.com/cookbook/managed-agents-cma-agent-security-review